**An old timestamp on a profile whose EFS status moved**

A customer's Enterprise Frontier Safeguards (EFS) status on Claude Platform can change while one of the user profile's fields keeps its earlier value. For a platform that offers EFS, this rules out sorting profiles by that field and rechecking only the ones at the top, because customers with real changes could be left out. The field that a status change doesn't always touch is `updated_at`, which Java and PHP developers see as `updatedAt` and C# and Go developers see as `UpdatedAt`.